Claude Code can make mistakes, like any tool. Anthropic's agentic coding tool might misunderstand your intent, introduce a bug, or over-engineer a solution, meaning build something more elaborate than the task calls for. Staying in the loop while Claude Code works helps you catch these problems early, and it is one of the key habits for using the tool effectively.